Emojis and inline SVGs may fail to render in some viewers, so a pure CSS shape is used to make DeFi position assets instantly recognizable in the report that compares TRES Finance balances with DeBank. That shape is a purple circle, 8px across, in `#a855f7`, drawn beside the asset name of each position row:

```html
<span style="display:inline-block;width:8px;height:8px;background:#a855f7;border-radius:50%;margin-right:6px;vertical-align:middle;"></span>
```

The instruction comes from `tres-asset-balance-validation`, a skill in the TRES Finance plugin for Claude Code.